A newsroom developer has two uses for a research agent: a job that asks one question and finishes, and a service that reporters can keep talking to. The `claude_agent_sdk/hosting/` directory of Anthropic's claude-cookbooks repository provides an execution path for each:

```
server.py            ← FastAPI + SSE server (the hybrid path)
run_once.py          ← ephemeral path: one prompt, print result, exit
entrypoint.sh        ← dispatches: ephemeral run vs. start server
```

For the one-question job, `run_once.py` is the ephemeral path: it takes one prompt, prints the result and exits. For the ongoing service, `server.py` is the hybrid path, a FastAPI server that streams its responses using SSE (server-sent events). The script `entrypoint.sh` dispatches between the two, either performing an ephemeral run or starting the server.